Priya leads quality assurance for a small team that ships both a website and a phone app. She already works in Claude most of the day and wonders whether her testing work for both products could live there too, from deciding what to test through to repairing what breaks.

The Claude marketplace lists a plugin for this called BrowserStack, under the listing name mcp-browserstack-com. Its stated purpose is to "Plan, run, debug, and fix tests across web and mobile," which covers both of Priya's platforms and each stage she cares about. To get it, she opens the listing at claude.com/marketplace/plugins/mcp-browserstack-com and selects the Add to Claude button on that page.